**Q: How do we get Claude Code to follow our company's coding standards without every developer pasting them in?**

Put the standards in CLAUDE.md files, which Claude Code references automatically. These files can work at two levels. For standards that apply across the company, deploy CLAUDE.md files to system directories. For guidance that belongs to one project, create a repository-specific CLAUDE.md file that covers the project's architecture and its contribution guidelines. Developers don't have to paste either kind in, since Claude Code picks them up on its own.